`high_risk` denials under the `auto` permission policy leave a Claude Managed Agents (beta) session running. When the server evaluates a tool call as high-risk, it blocks that call and gives the agent an error tool result: `is_error` is `true`, and the content reads `Permission to use {tool_name} has been denied.` The decision is final from the client's side, because your client has no way to override it.